Halfway through a database refresh, a junior administrator sees output he doesn't recognize. His instructions list the commands but never say what success looks like or how to react to an error. The template of the `/runbook` skill in Anthropic's Operations plugin gives every step three parts that address this gap. In the Procedure section, each step is numbered and named, and it looks like this:

````markdown
#### Step 1: [Name]
```
[Exact command, action, or instruction]
```
**Expected result:** [What should happen]
**If it fails:** [What to do]
````

The block holds the exact command, action or instruction. The "Expected result" line tells the reader what should happen, so he can compare it with what he sees. The "If it fails" line says what to do when the step goes wrong. Step 2 repeats the same shape.